A program officer at a family planning nonprofit has a national average in hand but suspects that it hides differences between poorer and richer households and between places where people live. She wants figures split into groups. The Demographic and Health Surveys (DHS) MCP on the Claude marketplace covers both the topic and the split. It lets AI tools query the DHS Program's public aggregate-indicator API to answer questions on fertility, mortality, maternal and child health, nutrition, family planning, and more. Its results can be disaggregated, meaning broken down into subgroups, along four dimensions: sex, age, residence, and wealth. She can therefore ask for a family planning indicator by wealth or by residence, and a colleague working on child mortality can ask for figures by sex or age through the same MCP.